**How the Claude Cookbook measured the orchestrator pattern**

The Claude Cookbook orchestrator-pattern notebook for Claude Managed Agents (beta), published July 2, 2026, tests a two-model team (a frontier orchestrator plus cheap workers) against a control. The control is one frontier agent with the same tools, held to the same verification standard and given the same question. On the authors' runs, both arms read about the same amount, and 84-98% of the team's input tokens were billed at the worker rate. Those runs were made before the notebook moved to the `multiagent_20261001` type.